A developer wrote a small bot that announces membership changes in the company's Claude organization. It now posts lines like "role changed from None to ..." and he suspects corrupt data.

The nulls carry meaning. In the Claude Compliance API feed, `GET /v1/compliance/activities`, the `claude_user_role_updated` activity covers role changes as well as additions to and removals from the organization. A null `current_role` means the user was removed from the organization. A null `previous_role` means the user was added to it. Both fields are optional, nullable strings. His Python bot can check for an explicit null before describing a role change:

```python
who = activity["user_email"]
if "current_role" in activity and activity["current_role"] is None:
    print(who, "was removed")
elif "previous_role" in activity and activity["previous_role"] is None:
    print(who, "was added")
else:
    print(who, "changed role")
```